When a Claude Code plugin keeps core commands in one directory, administrative commands in a second and workflow automation commands in a third, the plugin's manifest names all three paths. Anthropic's plugin-structure skill gives the following line for this categorized structure in its `component-patterns.md` reference, with one entry per directory:

```json
"commands": ["./commands", "./admin-commands", "./workflow-commands"]
```

The manifest field that carries the list is the `commands` array.